Yuki, an open-source contributor, has drafted a long explanation of a plugin layout she sees often and wants to add it to the Claude Code guidance on arranging plugins. She is unsure where it should go and what else must change.

The README of the plugin-structure skill, in the plugin-dev toolkit of anthropics/claude-plugins-official, gives five steps for updating the skill:

1. Keep SKILL.md, the core file, lean and focused on core concepts.
2. Move detailed information to `references/`.
3. Add new `examples/` for common patterns.
4. Update the version in the SKILL.md frontmatter.
5. Ensure all documentation uses imperative/infinitive form.

Following these, Yuki puts the detailed explanation in `references/`, adds the common layout under `examples/`, leaves SKILL.md short, updates the version in its frontmatter, and rewrites her sentences in imperative or infinitive form.